**Questions and answers for administrators deploying Claude Code 2.1.325**

*Our managed settings turn the sandbox on. Why do sandboxed Bash commands prompt now?*
From 2.1.325, sandboxed Bash commands go through the normal permission flow by default. To keep them running without prompts, set `sandbox.autoAllowBashIfSandboxed: true` in your highest-ranking managed source.

*Does `sandbox.failIfUnavailable` stop cloud sessions from starting?*
It does not stop Claude Code on the web, cloud scheduled tasks or Cowork cloud sessions, as of this version. They start despite the setting, since their hosted container has no command sandbox.

*Which remote marketplace plugins count as ours?*
Plugins of a remote marketplace count as the organization's when managed settings declare and enable them and list them in `prependPlugins` or `appendPlugins`.

*Is `pluginDigests` still used?*
No. It was deprecated in 2.1.325 and is ignored.

*Our gateway exposes a model ID that Claude Code doesn't recognize. Can we set its context window?*
Yes, if the ID starts with `claude-`. The `CLAUDE_CODE_MAX_CONTEXT_TOKENS` environment variable now also sets the context window for unrecognized IDs with that prefix, for example a gateway's `claude-sonnet-latest`.

*What do users see when our policy blocks a request?*
They see the error, and beneath it a new line on how to continue. It gives two routes: run `/rewind` and change the message, or run `/clear`.